Blank output is what an engineer at a seed distributor gets from one deployment while auditing how Claude reaches the order-history server. A second deployment prints a value that matches nothing in the admin settings. Both have carried traffic before.

The check of an MCP tunnel in Claude Enterprise covers both results. The engineer prints the fingerprint of each install's certificate authority (CA), but the proxy can use an old CA that the command doesn't print. If an install that has ever connected to this tunnel prints nothing, or prints a fingerprint that an Owner doesn't find under **Certificates** on the tunnel's page, add the old CA fingerprint from your records to the expected list.

The Owner helps with this step, since it involves looking under **Certificates**. The Owner then compares the completed list with the tunnel's page and checks each token.